During a live demo, Nnamdi realizes that he meant to change Claude Code's speed setting before kicking off the task, and Claude is already working. He assumes he must wait for the turn to end or cancel it.

Neither is necessary. The `/fast [on|off]` command toggles fast mode on or off in Claude Code, and it can be used while Claude is working:

```
/fast on
```

When the demo ends, he switches it back:

```
/fast off
```

One limit matters for the nightly script he also maintains. Availability of `/fast` in non-interactive mode, where Claude Code is run with `-p`, is limited, so he should not assume that the command behaves there as it does in an interactive session.